**Q: Told Claude in Slack "Babysit this PR until it merges." It merged with review comments still open. Why?**

The task named the merge as the only end condition. With Claude Tag, that wording can produce a merge the moment approvals arrive, before open review comments are addressed. Spell out everything the condition includes. If what you mean is approvals present, comments resolved and your final go-ahead, write all three into the task:

```text
@Claude babysit this PR. Done means approvals are present, all review comments are resolved, and I've given my final go-ahead to merge.
```

Wording like this steers Claude but doesn't restrict it. If a merge must wait for you, also enforce that outside the conversation with a control such as branch protection.